**What am I looking at when I open an access bundle in Claude Tag?**

*First week helping administer Claude in Slack. I clicked a bundle and want to understand the page before I touch anything.*

A Claude Tag access bundle's page has three parts. `What's in it` lists what the bundle carries: connections (shown as connectors), repositories, domains, and plugins, each put there with `Add`. `Where it applies` shows every place the bundle reaches. `Instructions` holds text that rides along wherever the bundle applies.

Before you edit a shared bundle, read `Where it applies`. A bundle can be attached to the organization, a workspace, or a channel, and that list tells you which places depend on the thing you're about to change.